Before routing another MCP server through an MCP tunnel in Claude Enterprise, an administrator may want to know how far the tunnel's protection goes. The question is practical, because a route, the line that maps a name to a server's internal URL, exposes each path on its internal host and port to Claude and to any process that can reach the proxy. The account of what a tunnel protects and what remains is on the reference page titled Security model.